During review of a satellite-imagery tagging agent, a teammate notices that one string was pasted into two places, under the assumption that the setting for summarizing long conversations has a single name.

Server-side compaction on Claude Platform, which summarizes the conversation inside the API, uses two identifiers that look alike but are spelled differently:

- `compact-2026-01-12`, with hyphens, is the beta. It goes in `betas`.
- `compact_20260112`, with an underscore and an unbroken date, is the edit type. It goes inside `context_management.edits`.

In the TypeScript SDK's tool runner, they sit side by side:

```typescript
const runner = client.beta.messages.toolRunner({
  // ...
  betas: ["compact-2026-01-12"],
  context_management: {
    edits: [{ type: "compact_20260112", trigger: { type: "input_tokens", value: 60_000 } }]
  }
});
```

The edit's trigger has the type `input_tokens` and accepts no threshold under 50,000 tokens. Compaction has further options too: `pause_after_compaction` and custom `instructions`.